A translation agency's project assistant stores each manager's issue-tracker key. The developer's plan is to save the key, drop his local copy, and fetch it back later for a separate script.

Saving works with Claude Managed Agents (beta), where a credential is added to a vault, the collection of one end user's credentials. In the Python SDK:

```python
credential = client.beta.vaults.credentials.create(
    vault_id=vault.id,
    display_name="Linear API key",
    auth={
        "type": "static_bearer",
        "mcp_server_url": "https://mcp.linear.app/mcp",
        "token": "lin_api_your_linear_key",
    },
)
```

`vault_id` picks the vault, and the `type` inside `auth` selects the kind of credential, here a fixed bearer token for an MCP server.

Fetching the key back does not work. Five secret fields are sensitive and write-only: `token`, `access_token`, `refresh_token`, `client_secret` and `secret_value`. No API response ever returns them, so his script has to obtain the key from somewhere other than the vault.